"Please run on American servers" reads the first line of the system prompt for a fantasy-football advice bot. Its developer wanted to fix where the model requests get served and hoped that a written instruction would do it.

Claude Managed Agents (beta) has a config field for this. `inference_geo`, part of the `model` config object, pins the geography that serves the agent's model requests. It takes `"us"` or `"global"`. On `client.beta.agents.create`:

```python
model={"id": "claude-opus-5-6", "inference_geo": "us"}
```

A bare model string has no room for the field, so the object form is required. The field is also applied in a per-session `model` override, meaning the `model` value inside an `agent_with_overrides` object on session create. Such an override does not carry over the agent's `effort`, so set that again if it matters.